**`session.thread_created` and per-thread watchers**

`session.thread_created` is the Claude Managed Agents event that announces a new child thread, carrying `session_thread_id` and `agent_name`. It drives the one-stream-per-thread pattern: read the session-level stream for the coordinator, and start a background watcher on each announced child's stream. In this Python code (`anthropic>=0.118.0`), `session` is an existing session.

```python
import threading

BETAS = ["managed-agents-2026-04-01"]

def watch_child(thread_id, agent_name):
    with client.beta.sessions.threads.events.stream(
        thread_id, session_id=session.id, event_deltas=["agent.message"], betas=BETAS
    ) as thread_stream:
        for ev in thread_stream:
            if ev.type == "event_delta":
                print(agent_name, ev.delta.content.text)
            elif ev.type in ("session.thread_status_idle", "session.thread_status_terminated"):
                break

with client.beta.sessions.events.stream(
    session.id, event_deltas=["agent.message"], betas=BETAS
) as stream:
    for ev in stream:
        if ev.type == "session.thread_created":
            threading.Thread(
                target=watch_child,
                args=(ev.session_thread_id, ev.agent_name),
                daemon=True,
            ).start()
        elif ev.type in ("session.status_idle", "session.status_terminated"):
            break
```